Something odd happened in a family-tree research assistant. The developer had switched web search off so that the agent would work only from uploaded parish records. After a tidy-up that resent a shorter tool list to the live conversation, the agent was searching the web again.

The cause is how `sessions.update()` works in Claude Managed Agents. The `tools` array it receives fully replaces the session's old one, settings included. A bare entry like this Python dict carries none of them:

```python
{"type": "agent_toolset_20260401"}
```

When the toolset's `default_config` and `configs` are dropped, or a custom tool loses its `permission_policy`, the permission policy reverts to `always_allow` and the web tools come back on. A trimmed list can therefore leave the session more permissive than it was. The fix is to carry those three settings into every replacement array, sent while the session is `idle`.